One kind of client object in the Anthropic Python SDK should be left unclosed when you finish with it: a copy that uses the same HTTP client as the client it came from. Such a copy is what `with_middleware()` returns when you add middleware for a single request. Chaining the call, as shown with your own `timing_middleware` function, needs no closing step.

```python
message = client.with_middleware(timing_middleware).messages.create(
    model="claude-opus-5-6",
    max_tokens=1024,
    messages=[{"role": "user", "content": "Hello, Claude"}],
)
```